Account-wide access on Zoom, granted through admin scopes, requires that a user with admin permissions authorize the app; such an app is called account-level. Access scoped only to the person who authorizes can be granted by any individual user, and that kind of app is called user-level. The Zoom plugin's zoom-oauth skill, in the anthropics/knowledge-work-plugins repository, sets out these two types for User Authorization, Zoom's authorization code flow.